The `message` listener in the partner-built Zoom plugin's Smart Embed postMessage Bridge Pattern example applies two checks before it handles anything from Zoom Phone Smart Embed. It returns early when `event.origin` is not `https://applications.zoom.us`, the value of `ZOOM_ORIGIN`. It then reads `event.data` as the payload and returns again if that payload has no `type` field.

```javascript
window.addEventListener('message', (event) => {
  if (event.origin !== ZOOM_ORIGIN) return;
  const payload = event.data;
  if (!payload?.type) return;
  // ...
});
```